**Q: New to MCP. If a tool call takes a while and the server streams the answer, what actually comes down the wire? And what do I get back for a notification?**

With the Model Context Protocol (MCP) Streamable HTTP transport, revision 2026-07-28, a streamed `tools/call` goes like this. The server opens a Server-Sent Events (SSE) stream that belongs only to that request. It may push notifications related to the request, such as `notifications/progress`, along the way. It then sends the JSON-RPC response, and the stream closes.

A JSON-RPC notification that the client POSTs gets no stream. If the server accepts it, the reply is `202 Accepted` with no body; otherwise it is an HTTP error status such as `400 Bad Request`. This revision's core protocol defines no client-to-server notifications over Streamable HTTP.